**Stopping Claude from running shell commands in Claude for Government**

An administrator can stop Claude from running shell commands during tasks in Claude Desktop and Claude Code, something Claude for Government permits by default. The change has side effects. Members lose **Advanced file analysis in Chat**, the sandboxed code execution used for data analysis, and **Terminal panel tools** in the Code tab switch off along with it. The control is the **Shell commands** switch, under Integrations on the admin portal's **Config** page.